"Make sure to use this skill whenever the user mentions dashboards, data visualization, internal metrics, or wants to display any kind of company data, even if they don't explicitly ask for a 'dashboard.'" That sentence, added to the description of an example dashboard skill, illustrates a slightly "pushy" description. Such wording is meant to combat undertriggering, the failure to use a skill when it would be useful. The advice and the claim that Claude currently tends to undertrigger, made with no model version specified, come from the `skill-creator` skill in Anthropic's anthropics/claude-plugins-official repository.